**One agent, deployed on Amazon Bedrock and Microsoft Foundry**

A computer use agent on Claude Fable 5.2 can succeed on Amazon Bedrock and fail with a 400 error on Microsoft Foundry while declaring the same tool. The cause is a `tools` entry of type `computer_20251124`, which Claude Fable 5.2 and Claude Mythos 5.2 accept on Amazon Bedrock and on no other platform. Where the error occurs, replace the entry with the `computer_toolset_20260801` toolset and revise the agent loop to work with it.